The full Developer API key, the secret your code presents when calling Claude, appears in the Claude Console one time only, right after you create it. Copy it at that moment and put it somewhere safe; a secrets manager is one suitable place. The Console will not show the complete value again, so if the key is lost, the fix is to create a new one.